# Decision guide: optional, default or required for a Claude organization plugin

An Owner of a Claude Team or Enterprise organization who wants members to have a plugin in claude.ai and Cowork has three availability values to pick from in **Organization settings**. The choice depends on who should start the installation and who can undo it.

**Only some members will want the plugin.** Pick **Available to install**. The plugin appears in the listing for members to discover, those who want it install it themselves, and they are free to remove it.

**Most members will want it, but opting out is fine.** Pick **Installed by default**. Every member starts with the plugin already installed, and anyone who doesn't need it can turn it off.

**Everyone must run with it.** Pick **Required**. The plugin is installed and permanently on, with no way for a member to switch it off or remove it. Consider your developers before choosing this value, because a required plugin also stays on in the Claude Code sessions that sync a member's account plugins.

| Question | Available to install | Installed by default | Required |
| :- | :- | :- | :- |
| Does the member install it? | Yes, if they want it | No, it is already installed | No, it is already installed |
| Can the member opt out? | Yes, by removing it | Yes, by turning it off | No |

One more question applies to the last two values: does the plugin bundle a connector? Neither **Installed by default** nor **Required** brings the connector along. An Owner has to add it in **Organization settings > Connectors**, after which members sign in to it individually, each connecting with their own account.